# Claude for Healthcare: An Overview of the Plugin

Claude for Healthcare, published in the GitHub repository anthropics/healthcare, packages healthcare work into one plugin. It covers payer, provider, pharma and general engineering use. The plugin has two kinds of parts to know first: skills, which are procedures that Claude reads, and MCP (Model Context Protocol) servers, which are connected to the plugin. Its README explains why a broad bundle is practical: skills load only when relevant, so the bundle stays cheap.

## The ten skills

The plugin ships with clinical-note-extract, clinical-trial-protocol, contracts, doc-extract, fhir, fhir-developer, fraud-detection, icd10-cm, prior-auth and procedure-coding. All ten come in the same plugin, whichever of the four areas a team works in.

## Hosted servers

Five MCP servers are hosted and require no setup. The plugin refers to them from its `.mcp.json` file. They are:

- CMS Coverage
- ICD10 Codes
- NPI Registry
- Clinical Trials
- PubMed

## Bundled servers

Two further servers work differently. Contracts Analyzer and FHIR have no hosted URL. They are bundled with the plugin and run locally over stdio, meaning standard input and output.

The README therefore lists seven connected servers in total, five hosted and two local. FHIR appears on both lists of parts: there is a local server named FHIR, and there are two skills, fhir and fhir-developer, that carry the same term in their names.